An outcome-oriented Claude Managed Agents session may show one more turn after its last rubric evaluation and only then become `idle`. That turn is a final acknowledgment, and no grading pass follows it. This sequence belongs to the case where the iteration limit has been hit, which the beta reports in the `span.outcome_evaluation_end` event with a `result` of `max_iterations_reached`.